The Delete Invite endpoint of the Claude API (`DELETE /v1/organizations/invites/{invite_id}`) answers a successful deletion of a pending invite with HTTP 200 and a JSON body. An example:

```json
{
  "id": "invite_015gWxCN9Hfg2QhZwTK7Mdeu",
  "invite_id": "invite_015gWxCN9Hfg2QhZwTK7Mdeu",
  "type": "invite_deleted"
}
```

The invite's ID is given under `invite_id` and repeated under the deprecated `id` field, while `type` has its fixed value for Invites, `"invite_deleted"`.